For quick scripts and development on a local machine, Claude Platform on AWS offers a simpler integration path: authenticating with an API key instead of signing requests. An organization with established AWS IAM roles, policies and auditing has a different fit available. The method that integrates with those existing controls, and that the platform regards as enterprise-native, is IAM request signing with Signature Version 4 (SigV4).